**Plan extraction helpers in the chief of staff notebook**

The Claude Cookbook notebook "The chief of staff agent" (published September 12, 2025) uses the Python Claude Agent SDK with `MODEL = "claude-opus-5-5"`. It defines three helpers for recovering a plan produced in plan mode, the `permission_mode="plan"` setting in which the agent drafts steps without executing them. `extract_plan_from_messages` reads streamed message text, `extract_plan_from_write_tool` reads captured Write tool calls, and `extract_plan_from_claude_dir` reads Claude's internal plan directory. All three exist because the agent can deliver its plan through any of those channels.

```python
extract_plan_from_messages(plan_content)
extract_plan_from_write_tool(write_tool_content)
extract_plan_from_claude_dir()
```